To create a cache control breakpoint at a particular content block in a beta Claude Messages API request, add the optional `cache_control` field to that block. Image, document and search result blocks accept the field, and so does the text block. That last kind is identified by `type: "text"`, needs a non-empty `text` string (minimum length 1), and may also carry optional `citations`. A message containing one minimal text block looks like this:

```json
{"role": "user", "content": [{"type": "text", "text": "Hello there."}]}
```